**Per-call values that go missing on a message thread**

Credentials or MCP servers given to a single call are absent from the tool results that a resuming tool runner sends. Four situations also require supplying per-call values again: a call failed, a stream broke, you are passing a resumption token, or you are disabling resumption. These rules come from the beta message threads of the Anthropic TypeScript SDK. Whenever `thread.toolRunner()` or a manual resume is possible, credentials and MCP servers should be configured at the thread level.